Keep-tail compaction (a summary followed by recent turns kept verbatim) and background compaction lack a natural append-only form on the Claude API unless the `compact-2026-09-04` beta for on-demand compaction is available. Append-only means that nothing already sent is changed, which is what keeps earlier thinking valid on preserved-thinking models like Claude Fable 5.2. Without the beta, the work is a decision and not a code change: measure what the shape costs, then explicitly choose `"error"` or `"drop_block"` for `prefix_mismatch_behavior`. Check the beta's model and platform availability first.